`github_repository` is a session resource type in Claude Managed Agents (beta) that mounts a GitHub repository into a session. In the PHP SDK, the resource is a plain array with `type`, `url`, `mount_path` and `authorization_token`. It is listed in the `resources` argument of `$client->beta->sessions->create`, next to `agent`, `environmentID`, `asyncTools` and `vaultIDs` (the IDs of vaults that hold MCP credentials).

```php
$session = $client->beta->sessions->create(
    agent: $agent->id,
    environmentID: $environment->id,
    asyncTools: ['type' => 'enabled'],
    vaultIDs: [$vault->id],
    resources: [
        [
            'type' => 'github_repository',
            'url' => 'https://github.com/org/repo',
            'mount_path' => '/workspace/repo',
            'authorization_token' => 'ghp_your_github_token',
        ],
    ],
);
```